**When boilerplate should become a bundled asset**

Requests to build a web app, such as "Build me a todo app," start from identical HTML/React boilerplate on every occasion. A Claude skill for that work benefits from keeping the boilerplate project files as a ready template, for instance in a folder called `assets/hello-world/`. The skill-creator skill in Anthropic's `anthropics/financial-services` repository uses this case to show when a skill's `assets/` directory is the right home for a resource, and it names the hypothetical skill `frontend-webapp-builder`.